**Mark Pike's vision for new lawyers**

Mark Pike, Associate General Counsel at Anthropic, envisioned a future in which new lawyers inherit their team's accumulated knowledge through prompt libraries and skills. A skill is a file of instructions and resources that Claude loads when relevant to a task. As Anthropic's December 8, 2025 article on its legal team describes the idea, a new hire would not read through old memos to learn the house style. The hire could instead invoke a skill that teaches Claude to write like the team's product lawyer or to format board minutes the way the corporate group prefers.